The Chart Integration Strategy in Task 5 (Report Assembly) of Anthropic's initiating-coverage skill sets the rate and placement of charts in an equity research report. One chart goes in for every 200-300 words of text, positioned immediately after the paragraph that discusses its topic. Company 101, the company background part on pages 6-17, should carry 8-12 charts interspersed through it. The intended result is dense, visually rich pages with 60-80% coverage.